**A 403 while registering an OIDC issuer with the Claude API**

An administrator who registers a trusted OIDC identity provider for workload identity federation may get HTTP status 403 back from the Claude API. For this request, `POST /v1/organizations/federation_issuers` (Create Federation Issuer), exactly one error code is specific to the endpoint, and 403 is the status it comes with. Reading `error.details.error_code` in the response body shows whether that code was returned: its value is `sandbox_egress_restricted`.